Systematic selection in the audit-support skill of Anthropic's finance plugin follows three steps for SOX control testing. The tester calculates the sampling interval as population size / sample size, picks a random starting point within the first interval, and then selects every Nth item from that point. The skill's illustrative example uses a population of 1,000 and a sample of 25, which gives an interval of 40. With a random start at item 17, the selected items are 17, 57, 97, 137 and so on.